**What order should I do things in when joining a Zoom Video SDK session on Android?**

The Video SDK skill in the partner-built Zoom plugin, found in the anthropics/knowledge-work-plugins GitHub repository, gives an Android example as a single Kotlin suspend function. It fetches a token, initializes the SDK, adds a session listener, joins the session, and only then starts video and audio:

```kotlin
suspend fun joinVideoSession(sessionName: String, userName: String) {
  val token = tokenApi.getVideoSdkToken(sessionName, userName)

  val initResult = videoSdk.initialize(initParams)
  check(initResult.isSuccess) { "SDK init failed" }

  videoSdk.addListener(sessionListener)

  val joinResult = videoSdk.joinSession(
    sessionName = sessionName,
    userName = userName,
    token = token
  )
  check(joinResult.isSuccess) { "Join failed" }

  videoHelper.startVideo()
  audioHelper.startAudio()
}
```

The function takes two strings, the session name and the user name, and both are used twice: once for the token request and once for the join call.